Redis, in the Kubernetes tier of the Claude Agent SDK hosting cookbook, holds the mapping from each session to the IP address of the pod handling it. The gateway, the service that routes traffic to agent pods, looks up the session ID in Redis whenever a request arrives, finds the pod IP, and sends the traffic there. Redis persists its data to disk, so these mappings survive restarts of the gateway.